Per-item review in a Claude Managed Agents (beta) dynamic workflow run means a second agent examines every item after the first agent. This review is the part of a run that raises quality, whereas reading items in parallel and combining the results provides speed and coverage. The cost is about one more agent per item. Leave the review out when the user wants the job done cheaply or quickly.